**I teach seventh-grade science and a colleague keeps telling me to look at Claude for Teachers. What would I actually get from it?**

Provided you are a verified K-12 educator in the US, Anthropic says Claude for Teachers gives you three things. The first is premium Claude capabilities. The second is a library of teaching skills. The third is a link to evidence-based curricula, which are mapped to standards in all 50 states. All three come free once you are verified as a US K-12 educator, so a verified seventh-grade science teacher in the United States would pay nothing for them.